Devon asked for practice bar questions and got a question back first: which exam, and where? He had never recorded either detail, and he wondered why the drill would not simply begin.

This is the exam-type gate in the `bar-prep-questions` skill, from the law-student plugin in Anthropic's claude-for-legal repository. The skill marks the step "do not skip". If the practice profile, the file holding the student's bar details, lacks the exam format or the jurisdiction, the skill tells Claude to ask before generating anything. The choices are the NextGen Bar Exam, the traditional Uniform Bar Exam (UBE) or a state-specific exam. Claude also asks for the jurisdiction, because, in the skill's words, "The scope of what's tested depends on both." Devon answers both parts, and only then are questions generated.